**What happens when the Agent SDK credit runs out?**

*My Agent SDK script quit working partway through the month, right after I spent my whole monthly credit. I figured it would just keep going. What happened?*

The outcome depends on whether you've enabled usage credits on your Claude plan. With usage credits enabled, Claude Agent SDK usage beyond the monthly Agent SDK credit flows to usage credits and is charged at standard API rates. Without them, Agent SDK requests stop until the credit refreshes at the start of your next billing cycle, which matches what you describe. Enable usage credits if you want the script to continue past the credit. This applies to eligible Pro, Max, Team, and Enterprise users starting June 15, 2026.